**Q: We're on a Claude Enterprise plan and right now everybody gets the same features. Is there a way to give different teams different access?**

Yes. Role-based permissions on Claude Enterprise plans exist for this purpose. They let your organization decide which features and connectors particular teams or groups of members can use, so Engineering might get Claude Code and Fast Mode while Marketing gets Cowork and Web Search. The same system can also hand out specific pieces of administration, such as billing or user management, to chosen people. Setup relies on two building blocks: custom roles, which define what is granted, and groups, which collect the members who receive those roles. It helps to know how both work before you begin.